**Q: My agent's history gets long. On Claude Fable 5.2, is there a supported way to shrink it, given that deleting old messages triggers errors?**

Use compaction on demand, a beta feature that Claude Fable 5.2 supports with the `compact-2026-09-04` beta header. It replaces older turns with a summary at a moment you choose.

The errors come from the prefix check, which returns a 400 when `system`, `tools`, or an earlier message has changed since the model produced a thinking block. The check requires append-only history, meaning your code adds messages and never changes, reorders, or removes earlier ones. Compaction on demand helps you stay within that rule. So do mid-conversation tool changes (beta), which add or remove tools without editing `tools`. Confirm each feature's availability for your platform.